Late in a sprint, a developer on a warehouse robotics dashboard is wiring up InvokeModel calls on Amazon Bedrock to turn fault logs into readable notes. A teammate's message gave him two model strings for Claude Haiku 4.5 with no explanation, and he cannot tell which to paste.

The endpoint decides it. InvokeModel and Converse belong to Amazon Bedrock's `bedrock-runtime` endpoint, which uses Bedrock-style model IDs. The two listings for Claude Haiku 4.5 are:

```text
Amazon Bedrock (bedrock-runtime): global.anthropic.claude-haiku-4-5-20251001-v1:0
Amazon Bedrock:                   anthropic.claude-haiku-4-5
```

Since the dashboard calls InvokeModel, the long ID with the `global.` prefix, the date `20251001` and the `-v1:0` suffix is the one he needs. The shorter `anthropic.claude-haiku-4-5` is the ID listed for Amazon Bedrock apart from the `bedrock-runtime` endpoint.